**Where uploaded skills belong to a single user**

On one Claude surface, an uploaded custom skill stays with the person who added it: the organization does not share it, and admins have no central management of it, as Anthropic's November 19, 2025 guide "How to create Skills" states. Two conditions apply there, namely code execution being enabled and a Pro, Max, Ultra, Team or Enterprise plan. That surface is Claude.ai, the Claude apps, where a user adds the skill in Settings.